`async_tools: {type: "enabled"}` on a Claude Managed Agents deployment (beta) gives each run's session async tools, which change how a client answers tool calls. One consequence concerns approvals. A call that pauses for approval in a deployment run is normally answered from a `session.status_idled` webhook handler, but with async tools that webhook might not fire for such a call. The client should therefore also list the events of sessions whose status is `running` to find calls awaiting approval.